Latency reduction strategies belong in the second phase of building on the Claude API, after prompt engineering. Latency here means the time a model takes to process a prompt and generate output. The first phase produces a prompt that works well with no constraints on the model or on the prompt. Only then does the developer try techniques that make responses faster. Reversing the order carries a risk: premature latency work might keep the developer from discovering what top performance on the task looks like.